To add spoken words in the middle of a Claude Code prompt, place the cursor there before holding `Space`, because hold-mode voice dictation writes the transcript wherever the cursor sits. Afterwards the cursor rests just past the new text, ready for a further recording to be appended. Words look dimmed while they are not yet final. A bar moving up and down with the microphone level replaces the prompt cursor as you record; the setting that stops this from happening is `prefersReducedMotion`.